**Q: Does the Claude Go SDK have something that handles the whole tool-calling back-and-forth and gives me the finished reply?**

Yes, the tool runner, which is in beta. Create it with `client.Beta.Messages.NewToolRunner`, passing a `[]anthropic.BetaTool` slice first and an `anthropic.BetaToolRunnerParams` second, with the request settings inside its `BetaMessageNewParams` field. Calling `runner.RunToCompletion(ctx)` runs the loop and returns the final message along with an error. `getWeather` and `calculateSum` stand for tools you've already defined:

```go
client := anthropic.NewClient()
ctx := context.Background()
runner := client.Beta.Messages.NewToolRunner(
	[]anthropic.BetaTool{getWeather, calculateSum},
	anthropic.BetaToolRunnerParams{
		BetaMessageNewParams: anthropic.BetaMessageNewParams{
			Model:     anthropic.ModelClaudeOpus5_6,
			MaxTokens: 1024,
			Messages: []anthropic.BetaMessageParam{
				anthropic.NewBetaUserMessage(anthropic.NewBetaTextBlock("What's 15 + 27?")),
			},
		},
	},
)

finalMessage, err := runner.RunToCompletion(ctx)
if err != nil {
	log.Fatal(err)
}
```